At a drone-mapping company, old credentials for the link between Claude and the flight-log server are never removed. The developer's reasoning is that anything past its end date has dropped off the books, so only live ones count against a quota.

A Claude Enterprise MCP tunnel counts differently. Each tunnel allows 20 connect tokens (which let a tunnel client connect and receive requests) and 20 setup tokens (which let the setup component manage the tunnel's certificate authorities). A token holds its place in that count until it's revoked, and expiry doesn't release it. If the tunnel has 18 expired connect tokens and 2 valid ones, none revoked, it's at its maximum of 20.

The cleanup step is revocation. For setup tokens, an Owner revoking each one after setup is already the expected upkeep, because a running install doesn't use them.